**A weekly digest of what Claude may contact**

Each Monday, a coffee roaster's operations lead wants a message listing the hosts Claude is permitted or forbidden to reach. The developer has been retyping it from notes.

The Claude Tag API (beta, Claude Enterprise organizations only) can list a Claude Tag Bundle's domain entries, the rules that allow or block named hosts. In the Python SDK, loop over `list` with the Bundle's `capp_` ID:

```python
client = anthropic.Anthropic()

domains = client.beta.organization.claude_tag.bundles.domains.list(
    "capp_011CZkZjLP1cWxj5EtMmdgbq"
)

for domain in domains:
    print(domain.id, domain.match.hosts)
```

The response is a paginated list, newest first, and the loop fetches more pages automatically as needed. Printing `domain.id` also gives the ID for any entry someone asks about later. The digest would be incomplete with this call alone: the list omits hosts that credentials allow, so the script should read the Bundle's credentials too.